Diego is learning the Claude Agent SDK and asked his agent one question: find and summarize the failing tests. His log shows several sets of token counts, and he wonders whether his code sent the prompt more than once.

It most likely didn't. One invocation of `query()` can involve multiple steps: Claude responds, uses tools, gets the results, and responds again. A step is a single request/response cycle within that call, and each step produces one or more assistant messages that carry token usage. Several usage records from one question are therefore normal in both the TypeScript and Python SDKs. Diego can group the records by message ID (`message.message.id` in TypeScript, `message.message_id` in Python), which also prevents double-counting when Claude uses multiple tools in one turn. For the estimated cost of the call, he can read `total_cost_usd` on the result message.